Cogent's investigative agent works autonomously on environmental context that the company's Claude-based platform builds by continuously pulling from scanners, logs, asset inventories and threat feeds. According to the Cogent case study on claude.com, the agent traces asset ownership across systems, synthesizes threat intelligence and business context into a risk score, and maps the remediation processes that apply to each asset. Security teams can also put questions to Cogent in plain language and receive explainable findings.